**Smallest Python "hello" to Claude from a federated AKS pod?**

*Issuer, rule and service account exist. Show me the client and one request.*

Import `WorkloadIdentityCredentials` from `anthropic` and pass it as `credentials`:

```python
import os
from pathlib import Path

import anthropic
import requests
from anthropic import WorkloadIdentityCredentials


def fetch_entra_token_via_federation() -> str:
    federated_token = Path(os.environ["AZURE_FEDERATED_TOKEN_FILE"]).read_text()
    response = requests.post(
        f"https://login.microsoftonline.com/{os.environ['AZURE_TENANT_ID']}/oauth2/v2.0/token",
        data={
            "client_id": os.environ["AZURE_CLIENT_ID"],
            "grant_type": "client_credentials",
            "scope": "api://<APP_ID>/.default",
            "client_assertion_type": "urn:ietf:params:oauth:client-assertion-type:jwt-bearer",
            "client_assertion": federated_token,
        },
        timeout=5,
    )
    response.raise_for_status()
    return response.json()["access_token"]


client = anthropic.Anthropic(
    credentials=WorkloadIdentityCredentials(
        identity_token_provider=fetch_entra_token_via_federation,
        federation_rule_id=os.environ["ANTHROPIC_FEDERATION_RULE_ID"],
        organization_id=os.environ["ANTHROPIC_ORGANIZATION_ID"],
        service_account_id=os.environ["ANTHROPIC_SERVICE_ACCOUNT_ID"],
        workspace_id=os.environ.get("ANTHROPIC_WORKSPACE_ID"),
    ),
)

message = client.messages.create(
    model="claude-opus-5-6",
    max_tokens=1024,
    messages=[{"role": "user", "content": "Hello from Azure"}],
)
```

The function trades the pod's Kubernetes-projected token for a Microsoft Entra token, and the SDK exchanges that for an Anthropic access token. Replace `<APP_ID>` with the client ID of the app registration that represents the Claude API audience.